`client.beta.sessions.events.send` delivers events from an application to a Claude Managed Agents (beta) session in the Python SDK. It takes the session ID and an `events` list. A user's message is an event of type `user.message` whose `content` is a list holding a text block.

```python
client.beta.sessions.events.send(
    session.id,
    events=[
        {
            "type": "user.message",
            "content": [{"type": "text", "text": "Write a script that prints the first 20 Fibonacci numbers"}],
        },
    ],
)
```

When streaming the response, make this call after the stream opens.